**References are per tab**

`ref_3` from one tab is not valid in another. In Claude's browser use tool (`browser_toolset_20260801`), an element reference issued by `read_page` or `find` is scoped to its own tab and expires when that tab navigates or its DOM changes materially. Detection falls to your application, since the API cannot tell that a reference is stale or unknown. Return an error result with text such as:

```text
Error: ref_3 is stale or not found on the current page. Re-read the page to get fresh references.
```

Supported models such as `claude-opus-5-6` respond by reading the page again.